**Q: Marketplace listings: photos plus descriptions, sellers worldwide. How many separate moderation models am I looking at?**

For languages, Claude removes the need for separate ones. Traditional ML approaches typically call for a model per supported language or an extensive translation process, whereas Claude's multilingual capabilities let it classify content in various languages without either. That streamlines moderation for a global customer base.

For media types, Claude is multimodal: it analyzes and interprets content across both text and images. This suits cases where different media have to be evaluated together, as with a listing's photo and its written description. Multilingual needs and multimodal needs are each an indicator for choosing an LLM such as Claude over a traditional ML or rules-based system.